An eval configuration that ran into more transient errors is systematically penalised on throughput if its output tokens are divided by total wall-clock time, because that total contains retries, queueing and prefill. Restricting the denominator to the decode phase avoids this: take the successful attempt, subtract its time-to-first-token (TTFT) from its time-to-last-token (TTLT), and divide output tokens by the result. This formula for output-tokens-per-second (OTPS) is what Claude checks for under "Output-tokens-per-second computed from clean interval" in `audit.md`, part of the eval-audit-and-sweep skill from Anthropic's "Picking the Right Model" workshop.